The `advisor_result` variant, which holds plaintext advice, comes from exactly five advisor models in the Claude Messages API's beta advisor tool: Claude Sonnet 4.6, Claude Sonnet 5, Claude Opus 4.6, Claude Opus 4.7 and Claude Opus 4.8. An advisor model is the one an executor model consults for guidance during a task. Any advisor outside that group, `claude-opus-5-6` included, answers with encrypted `advisor_redacted_result` content.